**When storage bound to another user profile is refused**

Suppose a Workspace on the Claude API has storage bound to one user profile, and an update names storage bound to another. The conflict can come from currently attached storage, or from storage that the Workspace once held for safeguards data and that is still active or draining. The remedy depends on the storage's role. If the Workspace uses it only for transcripts, detaching it resolves the conflict. For safeguards storage, detaching doesn't help, and a new Workspace has to be used instead. The beta Update Workspace endpoint signals this situation with HTTP 400 and the code `storage_profile_still_required`.